A principal investigator in a neuroscience lab is preparing a paper whose evidence is spread over databases and years of files. She expects a long back-and-forth and wants to learn where the evidence is thin before reviewers do.

Claude for Research Labs, one of the offerings that Anthropic lists for higher education, connects Claude to the databases and files that a user's research depends on. That connection gives Claude her lab's material to work from.

Anthropic describes three things that it does. It holds context across a long conversation, which suits the extended exchange she expects. It helps spot gaps in the evidence. It also drafts sections grounded in what is there, meaning the connected databases and files.